Some Telegram posts exist to fix an error, report a delay or cancellation, give an update on an incident, or clarify an earlier point. For a channel or a group, such posts can be prepared with four elements: an accurate chronology, uncertainty, a clear action, and evidence. Within the Telegram Posts Skills - Automations.app plugin on the Claude marketplace, this job goes to the skill `telegram-correction-status-update`.